A crystallographer looking at a designed complex asks how its contact surface compares with that of a known binder. In the binder-gauntlet dossier template, part of a de novo miniprotein binder skill in Anthropic's life-sciences GitHub repository, section 7, Interface metrics, shows the designs and the positive control side by side. The quantities reported are buried SASA (solvent-accessible surface area), shape complementarity, H-bonds and salt bridges, buried unsatisfied polar atoms, and the interface hydrophobic fraction. One condition is written into the section's heading: these metrics are "uncalibrated unless Rosetta/FoldX available." On a machine with neither Rosetta nor FoldX, the crystallographer reads the values as uncalibrated, with the positive control's numbers beside them for comparison.